Ten months of validity remain on the certificate that a boat builder uses for Claude's access to its engineering drawings. Now the team is exposing a second internal service, a resin and timber stock list, and its address isn't named on that certificate. The developer searches for a special "add an address" routine and finds none.

On a Claude Enterprise MCP tunnel with your own certificates, adding a hostname is a renewal. The procedure is the one used before an expiry date: issue a new `tls.crt` and `tls.key` from your certificate authority (CA), check them, write both files to each install, and confirm the reload in the `mcp-proxy` log.

The check needs each route's hostname, or the wildcard for the tunnel domain, to appear as a `DNS:` entry. The proxy loads the new certificate with no restart.